If the Claude Console says that storage can't be attached for transcripts yet, or that your bucket can't store Cases and transcripts, contact your Anthropic account team. Do the same when "Another organization's External Storage" begins the sole failed check. Other failed checks are yours to correct before saving the workspace once more. This guidance applies to an Enterprise Frontier Safeguards (in beta) bucket on Amazon S3 without fixed role names that Anthropic refuses under **Safety Case and Transcript storage**.